# Design note: how much of an invalid Claude Code policy survives

Claude Code keeps different amounts of an organization's managed settings depending on where the error is and where the policy came from.

**Delivered sources lose the smallest piece.** For a managed settings file, MDM profile, registry value or server-managed payload that fails schema validation, repairable entries are skipped one at a time, each with a warning. One invalid permission rule is the typical case. A value that is still invalid afterward is dropped, except for keys that fail closed, which fall back to a restrictive reading.

**Four blocks are mended per field.** On v2.1.282 or later, an error in `permissions`, `autoMode`, `worktree` or `attribution` doesn't discard the block. Locks lean restrictive: an invalid `permissions.disableBypassPermissionsMode` reads as its restrictive value. An invalid `permissions.defaultMode` becomes `default`.

**Grants wait for their restrictions.** On the same versions, the allow side of a block is held back while its restricting side is broken:

| Block | Condition | Withheld |
| :- | :- | :- |
| `permissions` | `deny` or `ask` can't be read at all | `allow`, `additionalDirectories` |
| `autoMode` | `soft_deny` or `hard_deny` can't be read, or lost an invalid entry | `allow`, `environment` |

The purpose is that grants never take effect without the restrictions written beside them. The report identifies every withheld grant and the list that couldn't be read.

**Computed policy has no drop stage.** A `policyHelper` is an executable, named by an MDM policy or managed settings file, that computes managed settings at startup. The `managedSettings` object it emits receives the same entry repairs, but any schema violation left over fails the entire helper run. At startup that means Claude Code refuses to start, exactly as if the helper had exited non-zero.